**Converting the Anthropic Gradle line into a `pom.xml` entry**

*A teammate sent me `implementation("com.anthropic:anthropic-java:3.27.0")` for our Claude Managed Agents trial, but my project is Maven. What do I paste?*

The three colon-separated parts of that Gradle declaration are the group, the artifact and the version of the Anthropic Java SDK. Maven takes the same values as separate elements:

```xml
<dependency>
    <groupId>com.anthropic</groupId>
    <artifactId>anthropic-java</artifactId>
    <version>3.27.0</version>
</dependency>
```

So `com.anthropic` becomes the `groupId`, `anthropic-java` becomes the `artifactId`, and `3.27.0` becomes the `version`. Both forms point to the same library, and `3.27.0` is the version that the quickstart for Claude Managed Agents (beta) uses. Your teammate's line is already correct for a Gradle build and needs no change there.